**Self-serve Claude Enterprise plans: removing seats**

Self-serve Claude Enterprise plans do not allow seats to be removed during the annual term. Seats can be added at any time, but reductions to the seat count take effect only at renewal. An organization that needs an exception can contact Anthropic's Sales team to discuss converting to a sales-assisted plan.